Will live sessions break if the browser interface of a self-hosted Claude Managed Agents server goes away? They won't. The API keeps agents and sessions working after the change, and the only thing lost is the webpage itself. That webpage is the console on your server, which is disabled by adding `serve: false` to the `console` section of the settings file and restarting your servers.